**Q: Users of my Claude Code plugin write settings three ways: no quotes, double quotes and single quotes. My script strips double quotes, so I assumed I was covered. Am I?**

Single quotes still need handling. YAML allows quoted and unquoted strings, and these three are equivalent:

```yaml
field1: value
field2: "value"
field3: 'value'
```

For `.claude/plugin-name.local.md` files, the plugin-settings parsing guide in the plugin-dev toolkit (anthropics/claude-plugins-official) removes both kinds of surrounding quotes. One `sed` handles double quotes and a second handles single quotes:

```bash
FRONTMATTER=$(sed -n '/^---$/,/^---$/{ /^---$/d; p; }' "$FILE")
VALUE=$(echo "$FRONTMATTER" | grep '^field:' | sed 's/field: *//' | sed 's/^"\(.*\)"$/\1/' | sed "s/^'\\(.*\\)'$/\\1/")
```

`FRONTMATTER` holds the YAML block between the `---` markers. A value without quotes passes through both quote-stripping commands unchanged.